**Q: The API disabled one of our Anthropic telemetry destinations. What's the way to get it enabled again if we manage it with Terraform?**

Use the Console or the API. The Anthropic Terraform provider does not change a telemetry destination's `state`, the attribute that says whether it receives deliveries, so those two are the routes for enabling the same destination again.

One Terraform command does leave you with an enabled destination:

```
terraform apply -replace
```

It carries a risk. The replacement deletes the old destination first, so export stops if the API refuses the new one.